Concurrent subagents on the Claude API, separate requests that work on independent subtasks in parallel, can raise cost. Each one reads its own context. Prompt caching has a limit here too, since requests sent at the same moment don't share a cache. Where a cost limit has been set, it covers the whole configuration: the main agent and its subagents counted together.